**Worked example: mapping five contacts at a growing account**

Suppose a rep asks for research on five people at one hypothetical customer. The Contact Signals Interpretation Guide in the partner-built Common Room plugin for Claude supplies two tools for the job: a Spark persona classification, which labels a contact's role, and a set of job/professional signals, which interpret career and team changes.

Contact A uses the product every day and argues for it inside the company. That matches the Champion, a daily user who advocates internally. A was also recently promoted at the same company. The guide reads such a promotion as growing influence, so this relationship has become more valuable.

Contact B rarely touches the product but has authority over the budget. The Economic Buyer persona fits, since it holds budget authority and may not use the product directly. B's team shows several new hires, which the guide treats as company expansion: budget may be available, and there is an expansion opportunity.

Contact C has been assessing fit and integration. This is the Technical Evaluator, who influences technical decisions. C's title has just changed to a decision-maker role, and the guide's direction for that signal is to upgrade the relationship strategy.

Contact D is a primary user of the product. As an End User, D influences renewal through NPS (Net Promoter Score) and feedback.

Contact E controls access. The guide calls this persona the Gatekeeper and warns that it must be navigated carefully.